# Anatomy of a TypeScript MCP server project

The mcp-builder skill in Anthropic's anthropics/skills repository sets out a standard shape for Model Context Protocol (MCP) servers built on v2 of the MCP TypeScript SDK. The shape covers the name, the files, the dependencies and the launch mechanism.

The package and the server share one name, `{service}-mcp-server`, written in lowercase with hyphens and without version numbers. A GitHub integration becomes `github-mcp-server`, and a Jira integration becomes `jira-mcp-server`.

Source code is divided by responsibility. `src/index.ts` holds the `createServer()` factory, which builds the server, together with transport selection. The client for the upstream API and the error messages belong in `src/api.ts`. The `src/tools/` directory contains one `registerXxxTools(server)` function per domain, and `src/constants.ts` defines `API_BASE_URL` and `CHARACTER_LIMIT`. Outside `src/`, the file `scripts/smoke.ts` is a self-check client, and `dist/` receives the build output, whose entry point is `dist/index.js`.

The template package.json lists five runtime dependencies:

```json
"dependencies": {
  "@modelcontextprotocol/express": "^2.0.2",
  "@modelcontextprotocol/node": "^2.1.1",
  "@modelcontextprotocol/server": "^2.3.1",
  "express": "^5.1.0",
  "zod": "^4.2.0"
}
```

Among the dev dependencies is `@modelcontextprotocol/client` at ^2.3.1. A server that runs only over stdio can remove `express`, `@types/express` and the two adapter packages, `@modelcontextprotocol/express` and `@modelcontextprotocol/node`.

Launching depends on two pieces that work together. One is the `bin` field:

```json
"bin": { "{service}-mcp-server": "dist/index.js" }
```

The other is the line `#!/usr/bin/env node` at the top of `src/index.ts`. With both in place, a host can start the server by running `npx -y {service}-mcp-server`.